An instructor teaching an evening course on AI agents wants students to watch an agent decide, act and stop. His slides only show a question and a finished answer, with nothing in between.

The Claude Cookbook notebook "Multi-document agents" (March 2, 2024) prints the steps in between. It uses Python, LlamaIndex and Claude Opus 5.5 (`claude-opus-5-5`), and builds each city's `ReActAgent` with verbose output:

```python
agent = ReActAgent.from_tools(
    query_engine_tools,
    llm=llm,
    verbose=True,
)
```

Here `query_engine_tools` holds the city's `vector_tool` and `summary_tool`, and `llm` is the Claude model. The agent prints its loop under fixed labels. Thought is its reasoning, Action is the tool name, Action Input is what the tool receives, and Observation is the tool result. Once the agent decides that no more tools are needed, a final Thought and an Answer follow. The Boston sample began this way:

```text
Thought: I need to use a tool to help me answer the question.
Action: summary_tool
Action Input: {'input': 'Summarize the sports teams in Boston'}
```